**The SDK browser toolset and its drivers**

The SDK browser toolset is a class, in beta, in Anthropic's Python and TypeScript SDKs for the browser use tool (`browser_toolset_20260801`). The SDK runs the loop and the checks you configure, while a driver controls the browser. You can start from a partner's driver or write your own. For reference, the `browser-toolset` directory of `anthropics/claude-quickstarts` contains a minimal Python and TypeScript driver that controls Chromium through the Chrome DevTools Protocol. It isn't production code.